`import` blocks spare you from hand-writing the resource block for an existing object in the Anthropic Terraform provider. Add one (example values shown), then let Terraform generate the resource block:

```hcl
import {
  to = anthropic_workspace.research
  id = "wrkspc_01AbCdEf23GhIj"
}
```

```bash
terraform plan -generate-config-out=generated.tf
```

Secrets, skill files and URLs are missing from the result, so add them in `generated.tf`. Check the outcome with `terraform plan`, and complete the import with `terraform apply`.